Five principles guide how Claude designs interviews when it works with Anthropic's human-resources plugin: Structured, Competency-based, Evidence-based, Diverse panel and Scored. Together they cover the questions that are asked, the people who ask them and the way candidates are rated. The list comes from interview-prep, a skill in the GitHub repository anthropics/knowledge-work-plugins.